Ruby LSP, the Claude Code plugin that integrates the Ruby Language Server, offers semantic highlighting, inlay hints and folding ranges. According to its Claude marketplace listing, these features help users read and understand Ruby code more effectively. Semantic highlighting marks code according to its meaning, inlay hints are annotations shown within the code, and folding ranges identify blocks that can be collapsed.